**Q: If I change my agent's system prompt in Claude Managed Agents, does that edit it in place? How do I tell which revision I ended up with?**

Calling `client.beta.agents.update(...)` in the Anthropic Python SDK creates a new version of the agent. The call returns the updated agent object, and its `version` attribute holds the number of the version you just produced:

```python
updated = client.beta.agents.update(
    agent.id,
    version=agent.version,
    system="You navigate GitHub repositories. Be terse.",
)
print(f"updated to version {updated.version}")
```

Read the new version from `updated.version`. The `version=agent.version` argument in the call is the version you are updating from, which Managed Agents checks so that a concurrent update from another process isn't silently overwritten.